**Comparing the negative and counter-target controls for PD-L1 in Binder Gauntlet**

In the binder-gauntlet skill (GitHub repository anthropics/life-sciences), control sequences are put through the very screen used for the designed miniprotein binders. That is Part A3 of the gauntlet, the skill's set of checks, and `rubric.md` Part 3 judges the design panel against the results. For the sample target, the IgV domain of human PD-L1, the negative controls come in three kinds, and an optional counter-target stands beside them.

| Role | Sequence | Origin |
|---|---|---|
| negative, no fold | shuffled PD-1 with the same composition | made in-session from the 4ZQK chain |
| negative, folded but unrelated | barstar | a barstar chain of PDB 1BRS |
| negative, format-matched | de novo miniprotein that binds another human receptor | the Neoleukin-2/15 chain of PDB 6DG6 |
| negative, format-matched | affibody against another receptor | the affibody chain of PDB 3MZW |
| paralogue or counter-target (optional) | human PD-L2 IgV domain | UniProt Q9BQ51 |

The shuffled sequence keeps PD-1's composition and is labelled "no fold"; it is produced during the session rather than cut intact from an entry. Barstar is a folded protein unrelated to the target. The two format-matched entries are binders whose targets are other receptors.

PD-L2, the closest paralogue of PD-L1, plays another role: it is the counter-target for anyone who wants a selectivity screen. Its IgV domain boundaries are chosen from the UniProt annotation. Species cross-reactivity, which falls under the gauntlet's check A6, is handled by adding the mouse and cynomolgus PD-L1 IgV domains from UniProt in the same way.